`setup-skill.md` is the setup walkthrough that Claude Code follows in the NVIDIA OpenShell demo of anthropics/claude-quickstarts. It does not carry the name `skill.md`, because `ant apply .`, the command that creates the demo's environment and agent, treats a directory holding a file of that name as a skill resource. Copying it to `~/.claude/skills/openshell-sandbox/SKILL.md` loads it as a skill in any session, but it still runs from the demo directory.